**What a value like `scan_01HXPT4R9V` is doing in a verdict**

`scan_01HXPT4R9V` is an example of an ID that an AI security server assigns to its own evaluation when denying an Inference hooks request for a Claude Enterprise organization. It ends up on the `inference_hooks_request_denied` compliance activity, hidden from the end user. Valid values use only `[A-Za-z0-9._:/-]` and run to 50 characters at most; null is also accepted. Break the format and the ID vanishes silently while the verdict's `action` stands. Neither personal data nor request content belongs in this field, `reference_id`.